**Identifying the plugins changed on a Claude Tag Bundle**

To see which plugins joined or left a Claude Tag Bundle, first check whether the Activity Feed event carries a value for `plugin_ids_incomplete`. Without one, the changed plugins aren't named. Otherwise, read the two lists, which hold at most 100 plugins apiece: `plugin_ids_added` for additions and `plugin_ids_removed` for removals. All three fields belong to the `ccr_agent_proxy_profile_updated` event. Access to the beta Claude Tag API is limited to Claude Enterprise organizations.